An inside-sales coordinator receives an email that describes a spacer in words, with no drawing attached, and asks for a price. The quote-build skill in the Claude for Manufacturing plugin calls this path A: text specifications and no drawing.

A quote line is path A when the intake form line's `geometry_path` is `A`, or when its geometry estimate's `geometry_path` is `A` or its `origin` is `built_from_text`. Any one of those conditions is sufficient.

On such a line every dimension was read from text, and no tolerance came from a drawing. The price is therefore a rough order of magnitude (ROM) and never a firm quote. Both documents say so in different words: the internal sheet opens with a ROM notice, and the customer document is titled Budgetary estimate.